An admin who opens the Claude Console's Data retention page and finds no **Encryption keys** section should select **Organization** from the dropdown menu at the top. That section is where an AWS KMS key is added on Claude Platform on AWS, after signing in to the Console through AWS. Click **Add key**, then supply a **Display name** and the **KMS key ARN**. The same work, including attaching the key to a workspace, can be scripted through API endpoints. Either route is part of setting up customer-managed encryption keys (CMEK).